A missing connector shouldn't stop a client review prep. Claude first searches for the system's tools rather than guessing a name pattern such as `mcp__orion__*`, since actual connector tools carry opaque prefixes. Finding none, it says "This is where I'd pull [data] from [system], but it isn't connected in this session," offers to take a paste or uploaded export or to skip, and continues. The custodian and research platform are simply left out, with no pasted substitute. The `pre-meeting` skill in Anthropic's Claude for Financial Advisors plugin calls this the Connector Placeholder Convention, defined in the onboarding skill.